The refund policy changed on Monday, the payments system was swapped last month, and the owner of a subscription company's support assistant cannot say whether the cancellation flow still behaves as it should.

Cresta Conductor, an agent builder on the Claude Agent SDK, lets its users check whether their agents are performing as intended. It turns the requirements and edge cases captured during the build phases into tests within its evaluation module. Teams can then monitor the workflows that need to work every time as policies, connected systems, and conversation patterns change. This gives them a practical way to update an agent as the business changes without losing the reliability of workflows they have already hardened. The approach carries over the evaluation discipline that Cresta applies to Conductor itself.